Claude for PowerPoint generates native PowerPoint charts from two kinds of input: data that is already in the deck, or data that the user describes. The charts remain editable directly in PowerPoint. Once Claude has built one, the user can reposition its elements, adjust its colors, and restyle its labels.